**Getting NetworkPolicy enforced on a local kind cluster**

A test that agent pods are blocked from the internet only means something when the cluster's network plugin, or CNI, enforces NetworkPolicy. A stock kind cluster falls short, since its default plugin, kindnet, has no such enforcement. The Claude Agent SDK Kubernetes hosting cookbook states that GKE, EKS, AKS and any cluster running Calico or Cilium enforce policies by default, so its egress-lockdown test needs no changes on them. For the local setup, the gap is closed by Calico, which the cookbook's `kind-quickstart.sh` script installs.